**We signed up on the Voyage AI platform directly and have a key from there. The setup steps I see now all mention MongoDB Atlas. What applies to us?**

You have a separate path. The Atlas steps create a model API key in MongoDB Atlas, and those keys work with `ai.mongodb.com` (or, when scoped to a geography, with that geography's endpoint). A key issued by the Voyage AI platform comes from a different place.

MongoDB covers your case in a tutorial titled "Migrate your applications to use the Atlas Embedding and Reranking API," available at https://www.mongodb.com/docs/voyageai/tutorials/migrate-to-atlas/. Consult it for moving your application over. If you use the `voyageai` Python package, check its version too, since an Atlas model API key needs 0.3.7 or later.